Checking how a sales pipeline is progressing, looking over recent activities and customer interactions, writing a note, and scheduling a follow-up are routine jobs in a customer relationship management (CRM) system. So are locating deals, contacts, organisations, activities and customer information, creating or changing records, and keeping deal, contact and organisation entries current. Claude can be asked to do these jobs in natural language through the Pipedrive connector, whose marketplace listing names them as its key features.